Two hundred laptops at a furniture manufacturer need a new desktop assistant, and Amara, the only endpoint engineer on staff, has three worries: each employee should sign in with their own work login, settings should go out through her device management system, and she would like an installer she can distribute herself.

The manufacturer uses Claude Desktop through AWS, and Anthropic's beta of Claude Desktop on AWS, Google Cloud, and Microsoft Foundry, announced June 22, 2026, gives IT teams three rollout tools that match those worries. Per-user SSO (single sign-on) covers individual logins. MDM (mobile device management) policy templates give her a starting point for the managed settings. An offline installer handles getting the app onto the machines. With these, Amara can deploy the one app that holds chat, Claude Cowork, and Claude Code across the company.